The Claude Enterprise Analytics API is one place to get token usage and cost, figures that the Compliance API session endpoints do not return for either local or remote sessions. Those endpoints also carry no host and device metadata, such as terminal type or workspace paths. OpenTelemetry logging, available for Cowork and Claude Code, supplies both categories: the host and device details and the token usage and cost.